**Is the Claude API federation exchange form-encoded, like other OAuth token calls I've written?**

*I was about to send form fields with my AWS-signed JWT.*

Send JSON instead. The Workload Identity Federation exchange is a POST to `https://api.anthropic.com/v1/oauth/token` with `content-type: application/json`. Your JWT goes in `assertion`, next to the JWT-bearer grant type and four identifiers; `organization_id` is a UUID.

```bash
curl -sS https://api.anthropic.com/v1/oauth/token \
  -H "content-type: application/json" \
  -d @- <<JSON
{
  "grant_type": "urn:ietf:params:oauth:grant-type:jwt-bearer",
  "assertion": "$JWT",
  "federation_rule_id": "fdrl_...",
  "organization_id": "00000000-0000-0000-0000-000000000000",
  "service_account_id": "svac_...",
  "workspace_id": "wrkspc_..."
}
JSON
```

Here `$JWT` is a shell variable holding the identity token. On success, the response contains an `access_token` that begins with `sk-ant-oat01-` and an `expires_in` value measured in seconds.